**Two ways to link a vector to its text**

Every embedding (a numerical vector representing a piece of text) in a retrieval-augmented generation (RAG) system needs a path back to the words it came from. One approach, used by some implementations, saves nothing but an ID that points to the original text. The other saves the text itself next to the vector. To keep things simple, Claude Academy's course "Claude with Google Cloud's Vertex AI" takes the second approach, passing the text under a `"content"` key to the `add_vector` method of its custom Python `VectorIndex` store:

```python
for embedding, chunk in zip(embeddings, chunks):
    store.add_vector(embedding, {"content": chunk})
```